A support engineer named Kofi wants Claude to answer questions from his company's internal manuals. So far he has a loose pile of scripts: one converts text to numbers, another writes files, and a third attempts a lookup. He would like one component that owns all of it.

The `VectorDB` class in the Claude Cookbook's Contextual Retrieval guide (September 2024, written in Python) is a model for that component. In a Retrieval Augmented Generation (RAG) pipeline, where relevant passages are fetched for Claude to use in its response, the class does three jobs:

1. Embedding generation: it converts text chunks into vector representations with Voyage AI's embedding model.
2. Storage and caching: it saves those embeddings to disk so they are not computed again, which saves time and API costs.
3. Similarity search: it retrieves the chunks most relevant to a query using cosine similarity.

Kofi's three scripts map onto these three jobs.